Waiting for a weather lookup to finish before starting an unrelated time lookup adds delay. When Claude returns both requests in one Claude API response, and both only read data and neither relies on the other, starting them together is usually safe and reduces latency. To run the calls from one turn concurrently, an application can use `asyncio.gather` or `Promise.all`. Tools with side effects, shared state or ordering requirements might be better run sequentially.